Two feature requests land on the same day at a tutoring marketplace. One asks for an agent that reads a single tutor's email and drafts replies. The other asks for an agent that sorts every new support ticket, whoever sent it. Both will call OAuth-protected MCP servers from Claude Managed Agents, and the developer wonders whether one authentication approach covers both.

The deciding question is whom each agent acts for. The email agent acts for one specific user, so the developer stores that tutor's token in a vault. The ticket agent acts for no single user, so it fits a workload authorization grant (WAG), which lets it call the server under its own identity with no secret to store.

WAG is in beta, the organization has to request access, and the ticket system's MCP server must support it.